Every June, a summer camp network creates a Slack channel per campsite. This year's developer assumes that connecting Claude's activity-planning tools to a brand-new channel will also prepare that channel as a side effect, saving a step.

Claude Tag does not work that way. The tools are a Bundle, a named set of access for Claude, and attaching it requires the channel's ID in the Claude Tag API, which starts with `slch_`. Only Slack channels and workspaces that are set up have an ID in the API, and attaching a Bundle never sets a channel up.

The order is therefore fixed: get the campsite channel set up, find its `slch_` ID, then attach the Bundle. The same prerequisite holds for a workspace and its `slws_` ID. The Claude Tag API is in beta, and access is limited to Claude Enterprise organizations.